**Timeline: zero data retention on Claude, from legacy ZDR to the EFS public beta**

**Legacy ZDR.** Anthropic historically made zero data retention (ZDR) safe to offer by relying on classifiers that screen each request individually for misuse. The company describes the limit of this approach: sophisticated attacks generally span multiple queries, so a single request might look harmless.

**EFS for internal use.** Enterprise Frontier Safeguards (EFS) kept the Claude alignment and real-time classifiers that legacy ZDR uses and added automated safety monitoring, which detects an attack split across requests and creates a case for review. Before the December 2026 public beta, EFS ZDR covered only a company's internal use of Claude. By Anthropic's account in December 2026, it had been developing EFS with over 100 customers, a quarter of the Fortune 100 among them.

**Private beta.** Customers like Blitzy, Grok Build, and Harvey worked to bring EFS ZDR to their own customers.

**December 17, 2026: public beta.** Anthropic announced that companies building products on Claude could offer EFS ZDR to their eligible customers. Through those products, the customers can access Anthropic's most capable models, like Claude Fable 5.2, with ZDR and automated safety monitoring to help detect sophisticated misuse. The beta was available on four platforms:
- the native Claude Platform
- Claude Platform on AWS
- Amazon Bedrock
- Claude on Google Cloud

Anthropic also noted that EFS can be deployed through consulting partners like Accenture, KPMG, and PwC.

**Still ahead at the announcement.** Support for Microsoft Foundry was described as coming soon.